To simulate the end of a turn in a Claude Code mod test, pass `{ turnId: '...', reason: 'answer', answer: '...', durationMs: 0, isAborted: false }` to `$.turn.complete`, after registering `() => ({ text: '' })` with `on` as the `turn.complete` stub. Such stand-ins for events return the event's result directly. Echoing the id with `($, e) => ({ turnId: e.turnId })` answers `turn.start`, echoing the text with `($, e) => ({ text: e.text })` answers `prompt.submit`, and `() => ({ isFilled: true })` answers `prompt.fill`.